Collibra's MCP server can trace business terms back to their underlying physical data, as stated in the Collibra plugin's Claude marketplace listing. The server is the connector between AI assistants and an organization's enterprise data intelligence platform. Its list of 24 tools includes `get_business_term_data` and `get_measure_data`.